A bakery that does not make wedding cakes has added one line to its chat prompt telling Claude to decline such orders, and the developer wonders whether anything more belongs there. Anthropic's customer support agent guide treats unsold products twice. Its Python car insurance example, on Claude Opus 5.6, states a rule in `ADDITIONAL_GUARDRAILS`: if asked about an insurance type the company lacks, politely say the service is not provided. It also acts the rule out in `EXAMPLES`:

```text
<example 1>
H: Hi, do you offer commercial insurance for small businesses?

A: Ah! Unfortunately, we don't offer commercial insurance at this time.
However, we do provide a range of personal insurance products including car insurance and electric car insurance.
Would you like to know more about these offerings?
</example 1>
```

The demonstration adds a step that the rule leaves out, a pointer to what is sold. The bakery's sample would decline wedding cakes and then mention its pastries and birthday cakes.